A site reliability engineer named Tobias wants every shell command in his Claude Code sessions screened twice: once by a fast rule that always behaves the same way, and once by something able to reason about the command.

The plugin-dev toolkit's hook-development reference, "Advanced Hook Use Cases", calls this multi-stage validation. A command hook, which runs a script, and a prompt hook, which gives a prompt to the LLM, share one `PreToolUse` entry whose matcher is `"Bash"`. That pairs a fast deterministic check with intelligent analysis:

```json
{
  "PreToolUse": [
    {
      "matcher": "Bash",
      "hooks": [
        {
          "type": "command",
          "command": "bash ${CLAUDE_PLUGIN_ROOT}/scripts/quick-check.sh",
          "timeout": 5
        },
        {
          "type": "prompt",
          "prompt": "Deep analysis of bash command: $TOOL_INPUT",
          "timeout": 15
        }
      ]
    }
  ]
}
```

The script gets a timeout of 5 and the prompt a timeout of 15. Tobias puts his fixed rules in `quick-check.sh` and leaves the deeper look to the prompt hook.